**An unanswered question ends the turn on close**

Closing a session while a question is still open ends the turn instead of letting it go on with no answer. That behavior arrived on November 19, 2026, in Claude Code 2.1.328, for sessions that run on a third-party provider or have telemetry or feature flags off. The sessions affected were those of Claude Desktop and the Agent SDK.